**Two MCP skill messages and their fixes in Claude Code**

`Unknown command` is a response that Claude Code can give when you send the command for a skill served by a Model Context Protocol (MCP) server. The remedy is to resend the command, and the same applies if Claude handles the command as ordinary text. A different message, `Claude Code could not read whether your organization limits this connector`, can appear in a prompt. That one calls for restarting Claude Code.